Each landscaping company on a scheduling platform should see how much Claude consumption its crews caused. The platform's developer assumes that calls involving the forecast function need separate metering and has started writing it.

Token counts already arrive with the reply. A tool use request on the Claude API, meaning one that lets Claude call functions, behaves like any other API request: the response includes both input and output token counts in its reported `usage` metrics. In Python:

```python
client = anthropic.Anthropic()
response = client.messages.create(
    model="claude-opus-5-6",
    max_tokens=4096,
    tools=[{
        "name": "get_weather",
        "description": "Get the current weather for a given location.",
        "input_schema": {
            "type": "object",
            "properties": {"location": {"type": "string"}},
            "required": ["location"],
        },
    }],
    messages=[{"role": "user", "content": "Is it dry enough to mow in Austin, TX?"}],
)
print(response.usage)
```

The follow-up request that returns the `tool_result` gets its own response and counts. Some server tools add usage-based charges on top of tokens.